The quarterly planning meeting is on Friday, and Noor, a marketing manager at an outdoor gear shop, has results from several advertising channels with no clear story. Her habit has been to repeat last quarter's budget split because sorting winners from losers takes too long.

Claude suits this job in two steps. First, it can analyze campaign performance data to identify the best and worst performing channels. Second, it can give specific budget reallocation recommendations for the next quarter. Noor shares her campaign data with Claude, asks which channels performed best and worst, and then asks how next quarter's budget should shift. The task is called "Analyze campaign performance" in the "Try a task" list on Claude Academy's page for Claude.